Text that gets read but never answered needs no careful wording. When a developer warms the Claude prompt cache with `max_tokens: 0`, the API processes the whole input, user turn included, and returns without a reply, so "ping", "x" or any other non-whitespace string serves equally well there. The thing to avoid is attaching `cache_control` to that turn, since the breakpoint has to sit on content that real requests share. This throwaway turn is the pre-warm's placeholder user message, for example `{"role": "user", "content": "warmup"}`.